**Telling which period and split an Analytics API row describes**

To know what slice of usage or cost a row from the Claude for Government Analytics API (in beta) represents, you need its time span and its breakdown. The time span is always expressed in UTC and is held in the row's `starting_at` and `ending_at` fields. The breakdown is held in `group`. Seeing `null` for `product`, `model`, or `actor` (the member) there has two possible meanings. Either your request left that field out of `group_by[]`, or the usage in the row has no value for the field.